**Why a list hides the flexibility in a course**

An instructor usually knows every topic in a course, yet a week-by-week list gives no hint about why each topic is where it is. A week that truly has to come first appears identical to one positioned by custom or by the textbook's chapter order. Telling them apart takes a view of the prerequisite relationships. Claude supplies that view when asked about an attached syllabus: its dependency graph splits forced ordering from habitual ordering and shows where weeks can be swapped.